**At what point can I free the memory I hold for a workflow run's status, and how do I read the outcome?**

Release it at `workflow_run.status_ended`. For a dynamic workflow run in Claude Managed Agents (beta), this is always the last status event, so no running or idle status comes afterwards. The outcome sits in `result`, a union on `type`:

- `{"type": "completed"}`: the workflow finished, which is not a sign that the work passed.
- `{"type": "stopped"}`: the agent stopped the run or the session was archived, and the event doesn't say which.
- `{"type": "error", "error": {"type": ..., "message": ...}}`: the run couldn't finish.

Switch on `result.type` first, since only an `error` result has `result.error`. The set of types can grow, so treat an unknown value as a run that ended some other way.